# Prompt Review: An Instruction That Stays on the Surface

**Context.** A participant is working on the Account Intelligence breakout of Anthropic's agent-sdk-workshop (anthropics/agent-sdk-workshop), where an agent writes briefings ahead of renewal calls. The instruction under review is:

```text
Summarize the account
```

**Comment 1: the instruction asks for too little.** The agent has three kinds of mock data: account details, recent interaction history (quarterly business review notes and support touchpoints), and a sales playbook knowledge base (KB) on churn signals, upsell triggers and competitive displacement. Nothing in this line connects the history to the playbook. The breakout uses this exact wording as the one that makes the agent read the happy numbers for Pelledryn Data Sciences (A-2201) and call it an easy renewal. Suggested replacement:

```text
Check every interaction against the risk playbook before assessing health
```

With that wording, the agent finds the note about the account's executive sponsor departing, cross-references the playbook and flags the risk.

**Comment 2: test playbook adherence.** One suggested tuning step adds the line below to the system prompt, to learn whether being explicit helps:

```text
Always check the churn-signals KB before assessing health
```

**Comment 3: no evidence threshold is stated.** The threshold is how much support a risk needs before it is reported. The breakout offers two wordings to compare, "Flag any risk signal" and "only flag risks with multiple confirming data points." Run both and compare the briefings.

**Comment 4: consider a fact-check step.** Prompt wording is one lever, and component selection is another. Adding the `verifier` sub-agent lets you fact-check claims against the interaction history before they go into the briefing. The thing to observe is whether it catches an error that the main agent made.